A DevOps engineer wants a list of her repository's workflows from a Claude Code cloud session. She first tells Claude to install GitHub's command-line tool and log in, then wonders why `gh pr` gets rejected.

The first two steps are unnecessary. The `gh` CLI is pre-installed and reads `GH_TOKEN` automatically, so `gh auth login` isn't needed. For an operation the session's built-in GitHub tools don't cover, she can ask Claude to call the REST API with `gh api` or to use a REST-based subcommand:

```bash
gh workflow list
```

The rejection comes from the GitHub proxy, which refuses subcommands that use GraphQL, such as `gh pr` and `gh issue`. The built-in tools already read issues and list pull requests.

Cloud sessions run on Pro, Max, Ultra, and Team plans, and on Enterprise seats that include Claude Code.